The keep-alive pattern in Claude prompt caching, meant for Claude Fable 5.2, Claude Fable 5.1, Claude Mythos 5.2 and Claude Mythos 5.1, has three parts. Mark the prefix with the default 5-minute TTL (time-to-live). While idle, re-send the previous request shortly before the entry would expire. On that repeat, turn `stream` off and set:

```json
"max_tokens": 0
```

Two kinds of request can't be reshaped like this: those using structured outputs (`output_config.format`) and those inside a Message Batches request. Give them the longer TTL:

```json
"cache_control": {"type": "ephemeral", "ttl": "1h"}
```